**Our Bedrock chat app uses Converse, and conversations are getting long. Can we have Claude summarize them with compaction?**

Not through Converse. On Amazon Bedrock's `bedrock-runtime` endpoint, compaction on demand is in beta, works on supported models only, and requires the InvokeModel API. Resumable Messages is also in beta there and is likewise available through InvokeModel. Anthropic's SDK calls InvokeModel, which reads betas from the `anthropic_beta` array in the request body. In Python:

```python
from anthropic import AnthropicBedrock

client = AnthropicBedrock(aws_region="us-west-2")

response = client.beta.messages.create(
    model="global.anthropic.claude-opus-4-6-v1",
    max_tokens=16000,
    betas=["compact-2026-09-04"],
    messages=[
        {"role": "user", "content": "List stops for a Lisbon walking tour."},
        {"role": "assistant", "content": "Alfama, Baixa, and Chiado."},
        {"role": "user", "content": "Now order them for a morning."},
    ],
    compaction={"type": "summarize"},
)
```

For Claude Opus 4.6, install with `pip install -U "anthropic[bedrock]<2"`, because models numbered 4.6 or lower don't support the newer default API version `2026-10-21` on Bedrock.